Tomás, a freelance consultant, wants his pull request to Anthropic's Ruby SDK to clear review without a round of small style comments. The automated linter handles a lot, but he asks what people still catch by hand.

According to the anthropic-sdk-ruby `CLAUDE.md`, Rubocop settles most formatting. The recurring manual points are these:

- Double quotes, unless the string contains them. `'{"a": 1}'` beats escapes, in YARD documentation examples too.
- Parentheses on calls with arguments inside methods and blocks.
- `alias_method`.
- Bracketed symbol arrays.
- `_1`/`_2` block params.
- A deliberate `Type === value` fenced with `rubocop:disable Style/CaseEquality`.

That last fence matters because autocorrect would otherwise turn the comparison into `is_a?`. Where Tomás meant `===` on purpose, he marks it:

```ruby
# rubocop:disable Style/CaseEquality
Type === value
```